Tickets, calls and documents consist of unstructured text, which has no columns of its own. Converting such text into structured columns, with every record read along the way, is the job of an AI table. Claude can create these AI tables when it is connected to Rippit, the bulk data analysis plugin available on the Claude marketplace.